**Consistent status latency at the price of a round-trip**

An MCP (Model Context Protocol) deployment may run its task-state store on one set of infrastructure and its actual tools on another. For such systems, checking on a task should show the same latency profile no matter which state the task is in. To allow that, SEP-2322 (Multi Round-Trip Requests, created 2026-02-03) has clients pick up the server's input requests with an additional trip, a cost its authors accepted and left open to later optimization. The status check is `tasks/get`, and the follow-up call is `tasks/result`. The proposal is a Final, historical record.